With the Claude Agent SDK, the work of building on Claude is split. The SDK supplies the agent loop (the repeating cycle that drives an agent's work) and tool execution, while the developer operates the process in which they run. This places it in the middle of the three build paths: it offloads more than the Messages API and keeps more control with the developer than Claude Managed Agents.